**Q: I'm writing a validator for our Claude API request builder. What should it check before allowing a `{"role": "system"}` entry in `messages`?**

Three position checks apply to a mid-conversation system message:

1. **Not first.** It cannot be `messages[0]`. The initial prompt belongs in the top-level `system` field.
2. **What precedes it.** The previous entry must be a `user` message, or an `assistant` message that ends in server-tool use.
3. **What follows it.** It must be the final entry in `messages`, or the next entry must be an `assistant` turn.

So user, system, assistant passes, while user, system, user fails the third check.

Have the validator look at the model ID and platform too. Claude Opus 5.6 and Claude Haiku 5.5 are among the supported models, and Claude Sonnet 5 is not.